Snow reports on ski resort websites are short, and the developer of a ski-trip app wants Claude to take in each one without first writing code to trim it. The app uses `web_fetch_20260309`, a version of the web fetch tool, which lets Claude retrieve webpages and PDFs through the Messages API.

That trimming step is called dynamic filtering: on Claude 4.6 and later models and Claude Mythos Preview, Claude can write and run code that filters fetched content before it enters the context window. Adding one property to the tool definition turns it off:

```json
{
  "type": "web_fetch_20260309",
  "name": "web_fetch",
  "allowed_callers": ["direct"]
}
```

The setting also bears on data handling. Dynamic filtering is the reason `web_fetch_20260209` and newer versions are not eligible by default for two zero data retention arrangements, Legacy ZDR and EFS ZDR. Restrictions apply to Covered Models.